In "Build an agent that thinks across tool calls", Anthropic has the developer create a small inventory agent on Claude. The project joins two Claude Platform capabilities: thinking, which is the reasoning Claude does ahead of an answer, and tool use. The finished agent reasons between its tool calls and holds on to that reasoning from turn to turn. One API rule matters for any agent of this kind: during a tool loop, the application has to store the thinking blocks from Claude's responses and send them back.